**Go 1.68.0, Java 2.59.0 and the Files types they replace**

Go SDK 1.68.0 and Java SDK 2.59.0 are two of the Anthropic SDK releases in which the beta Files namespace changed. Before them, the namespace's types matched the shapes returned under the `files-api-2025-04-14` header. From them on, the types match the stable Files API shapes. An integration that depends on the older types should remain on an earlier release until it has migrated off those types.